Claude Platform on AWS and Claude Models on Google Cloud (Anthropic managed) both offer data residency, with different limits on configuration. On the AWS platform, workspace geo, which controls data at rest and endpoint processing, is not configurable. On the Anthropic-managed Google Cloud platform, workspace geo is likewise not configurable, and neither are the workspace's inference geo settings, which govern where model inference runs at the workspace level.